A museum's audio-guide backend already builds a Google credentials object at startup for its other Google Cloud calls. The developer adding exhibit descriptions through Claude Models on Google Cloud (Anthropic managed), the Claude API run by Anthropic and reached through a Google Cloud project, wants Claude requests to use that same identity.

The SDK client accepts such an object at creation. In Python, where `google_creds` is the existing object:

```python
from anthropic import AnthropicGoogleCloud

client = AnthropicGoogleCloud(credentials=google_creds)
```

Each SDK names the option differently:

* TypeScript: `googleAuth`
* C#: `GoogleCloudClientOptions.GoogleCredential`
* Java: `.googleCredentials()`
* PHP: `googleCredentials`
* Ruby: `google_credentials`
* Rust: `.auth(credentials)`

The Go SDK doesn't have this option. A credentials object ranks second: a token provider passed to the client takes priority over it, and it takes priority over Application Default Credentials.